Confusing consent flows have been treated as deceptive by the Federal Trade Commission (FTC), and the agency's current enforcement posture on them should be verified. This trend is filed under the label "dark patterns". It is one of the FTC enforcement trends recorded, as of May 2026, in the Privacy Currency Watch, the list of fast-moving privacy law areas in the privacy-legal plugin of Anthropic's claude-for-legal repository.